A network administrator is told that traces aren't reaching the company's collector. The failure message says `invalid address`, although he is sure the hostname is spelled correctly.

The message comes from `delivery_health.traces.last_error`, a read-only field of the `anthropic_telemetry_destination` resource in the Anthropic Terraform provider that describes the most recent failed delivery. It reads `invalid address` both for a hostname that doesn't exist and for an address that isn't publicly routable, so he should check the second cause too.

Other example messages are `temporary DNS failure`, `TLS failure`, `timeout`, `connection failure`, `HTTP error (status 503)` and `redirect (status 301)`. The field never contains the endpoint's response body, a header value, a network address or TLS details. The OpenTelemetry export guide explains the likely cause of each error.